A computer science student writing a report asks how a large company can decide which of its many tests to run for one small code change. Anthropic's approach, described by Sachin Malhotra in September 2026, is a deterministic test impact analysis service, also called a test selection service. It chooses tests for each change based on past performance and package relevance. Two deterministic components must stay in sync for it to work. The "listener" records the test results from every CI (continuous integration) run. The "selector" reads that test result history and determines which tests run on which opened pull requests. Malhotra notes that the practice is not uncommon and that a category of vendors has offerings in this area.